The `/review-contract` skill in the Legal plugin of Anthropic's knowledge-work-plugins repository states its negotiation strategy in three sentences: "Lead with Tier 1 items. Trade Tier 3 concessions to secure Tier 2 wins. Never concede on Tier 1 without escalation." Tier 1 covers Must-Haves (Deal Breakers), Tier 2 covers Should-Haves (Strong Preferences), and Tier 3 covers Nice-to-Haves (Concession Candidates) in the skill's Negotiation Priority Framework.